Foreign geometry, meaning bodies or sketches that should not be in a copied CAD document, is caught at two moments. If it appears right after the save-as, when the copy should list exactly what the prior model held, the add-in is replaying an earlier script and Claude asks the user to restart Fusion rather than continuing. If it appears after the parameter changes, when only the original names and whatever the step made are allowed, the step is failed with both lists kept on record. These are the before and after integrity checks of `adapt-prior-model.md` in Claude for Manufacturing.